**Q: Are cancelling and deleting a message batch the same permission? I'm writing a cleanup script and want to know what it depends on.**

They're distinct. For Claude Models on Google Cloud (Anthropic managed), the three batch operations that change something each have their own IAM permission:

| Action | Route | Permission |
| --- | --- | --- |
| Create | `POST /v1/messages/batches` | `messageBatches.create` |
| Cancel | `POST /v1/messages/batches/{message_batch_id}/cancel` | `messageBatches.cancel` |
| Delete | `DELETE /v1/messages/batches/{message_batch_id}` | `messageBatches.delete` |

A script that does both cancelling and deleting relies on `messageBatches.cancel` and `messageBatches.delete`. Among the predefined roles, only `roles/claude.user` and `roles/claude.admin` hold these three permissions. Run under `roles/claude.viewer`, the script's cancel and delete calls would get an HTTP 403 error from Google Cloud.